Reading an account's indicators settings from the Zoom Revenue Accelerator API takes a single GET request, and the Accounts tag offers two paths for it. The partner-built Zoom plugin for Claude flags `/iq/settings/indicators` as deprecated in its endpoint inventory. The path without that flag is `/zra/settings/indicators`, and a GET request to it is the operation identified as `accountIndicatorsSettings`.